Prompts, Claude's replies, and the tool calls and results between them are what a Claude Enterprise organization can pull from a session that ran in the cloud. That record is partial. Images and thinking blocks are never in it, it does not hold every message delivered to Claude, and some `user` messages come from something other than a human. The Compliance API serves the record from its remote session messages endpoint, at the path `/v1/compliance/apps/sessions/remote/{session_id}/messages`, using a GET request.